**Q: Our team keeps having to clear Claude's old review by hand because of "Claude's approval still stands; dismiss it". Can we configure something so this comes up less?**

Yes. Ask a repository admin to turn on the GitHub setting **Dismiss stale pull request approvals when new commits are pushed**. The **Claude Approvals** check shows that title when GitHub didn't let Approvals dismiss Claude's review, and with the setting on you'll see it less often, though it can still appear.

Weigh the side effect before you ask. The setting isn't limited to Claude's review: GitHub then dismisses everyone's earlier approvals on most pushes. Human reviewers who already approved may have to approve again after the author pushes new commits.